`browser.toolResult` (Python: `browser.tool_result`) never sees a skipped call in Anthropic's manual loop for the beta browser toolset. After a failure in the turn, the loop writes the block itself and moves on with `continue`. `NOT_EXECUTED` holds "Not executed: an earlier action in this turn failed." The TypeScript SDK version:

```typescript
if (failed) {
  results.push({
    type: "tool_result",
    tool_use_id: call.id,
    toolset_name: call.toolset_name,
    content: NOT_EXECUTED,
    is_error: true
  });
  continue;
}
```